A problem you understand and the will to solve it are what shipping real software now requires, according to Anthropic, which said a computer science (CS) degree or an engineering team is no longer needed. Anthropic used that view to introduce sessions built around working demos and real code, along with the techniques behind each. They ran on the Builder stage at Code with Claude London: Extended on 20 May 2026.